**A background job resends every failed Claude API request**

Picture a worker that wraps its Claude API call in one broad handler and resends on any failure. An overloaded API (529) and a malformed request (400) look identical to it, although only the first is worth another attempt. The Anthropic SDKs define a distinct class per status so that code can tell them apart. The remedy is separate clauses: rate limits (429, except one caused by a spend cap), statuses from 500 up and network failures are retried, while the remaining 4xx errors are not. In Python the retryable classes are `anthropic.RateLimitError`, `anthropic.InternalServerError` and `anthropic.APIConnectionError`.